**Earlier 3P sessions can arrive even with the import wizard off**

An administrator might leave `enabled` under `claudeAiImport` at its default, keeping the import wizard off in Claude Desktop on third-party (3P), or restrict imports to certain claude.ai organizations with `allowedOrganizationUuids`. Sessions from a previous third-party configuration on the same computer can still be brought in without the wizard in either case. They come through the automatic import of earlier third-party sessions, which those two settings do not govern.